**Q: What information can I read back when I look up External Storage with the Anthropic Terraform provider?**

The `anthropic_beta_external_storage` data source exposes eight read-only attributes: `created_at`, `display_name`, `id`, `provider_config`, `setup_template_version`, `status`, `updated_at` and `user_profile_id`.

Most of them are strings, while `provider_config` and `status` hold nested attributes. Expect nulls in a few places. `display_name`, the human-friendly display name, is null if none was set. `user_profile_id` is the user profile the storage is bound to, or null. `setup_template_version` is null when no version was recorded. The `id` attribute gives the External Storage ID.